**A newly granted feature hasn't appeared yet**

A member of a Claude Enterprise organization reports that a capability an admin granted five minutes ago is still missing. Two ordinary causes are worth ruling out before editing anything again. The first is timing, since up to 15 minutes can pass before the update applies. The second is the open browser page, which the member may have to refresh to see the new access. Both points apply to custom role changes generally.